The Claude API reference and the command `ant --help` describe the same set of things from two places. `ant` is the command-line tool for the Claude API, and each API resource it can reach has an entry in the API reference. The help command prints the names of those resources in the terminal:

```bash
ant --help
```

Resources that are in beta, including agents, sessions, deployments and environments, sit under the `beta:` prefix, and nested resources are joined with colons, as in `beta:sessions:events`.